**Two quick ones on Claude JSON outputs: must I write raw JSON Schema, and can I skip mismatch handling?**

No to both. For the first, the Claude API's JSON outputs feature lets you describe the structure as a JSON schema or as a type in your programming language. In the Python SDK, for instance, a Pydantic model passed as `output_format` to `client.messages.parse()` does the job.

For the second, a response might fail to match your schema in rare cases, so keep a path for that. On models later than Claude 5.5, a stop reason can tell you when it happened. That signal is specific to those later models; Claude 5.5 and earlier have separate structured outputs guidance.